The termination-review skill in Anthropic's employment-legal plugin tells Claude not to compute a back-pay number within the review, whether for severance modeling, settlement posture or an exposure estimate. Claude is to route the calculation to Step 2a of the `wage-hour-qa` skill and use its regular-rate scaffold, a structured method for the computation. The failure it guards against is a clean-looking wrong number. Every back-pay number carries this tag:

```
[verify — consult wage-and-hour counsel before asserting or paying]
```